**Q: A teammate changed a workspace's storage in the Claude Console yesterday, and I find nothing about it in Cloud Audit Logs. Is my filter wrong?**

The filter may be fine. For Claude Models on Google Cloud (Anthropic managed), Cloud Audit Logs doesn't record some of the changes made on the Claude Console's Data retention page, which is where you configure Enterprise Frontier Safeguards (in beta). The unrecorded ones are changes to:

- storage destinations
- the policy for new workspaces
- a workspace's storage
- a workspace's key
- a workspace's Anthropic Human Review setting

Your teammate's edit is a change to a workspace's storage, so an empty result in Cloud Audit Logs is expected and doesn't show that the setting stayed the same.